**We're porting an embeddings script from Python to TypeScript. Should I wrap `fetch` myself, or did Voyage AI publish something for us?**

Voyage AI publishes an official TypeScript client, alongside the `voyageai` Python package and the option of raw HTTP requests. There is one setting to carry into the port: when your credential is a model API key created in MongoDB Atlas, the client's `environment` option has to be set to this URL:

```text
https://ai.mongodb.com/v1
```

MongoDB's documentation describes that setup under "TypeScript client". Wrapping `fetch` is still possible, since the Atlas Embedding and Reranking API accepts plain HTTP requests, but with the official client available you aren't required to do it.